**I'm pretty new to managing our organization through the Claude API. I fetched the IP allowlist, made my edits, posted it back, and got `ip_allowlist_version_mismatch`. What happened, and what do I do now?**

The list changed between your read and your write. On the beta Replace IP Allowlist endpoint (`POST /v1/organizations/ip_allowlist`), HTTP status 409 with `error_code: "ip_allowlist_version_mismatch"` means the allowlist has been modified since `ip_ranges_version` was read. None of your edits were saved. The fix is to read the list again, using `GET /v1/organizations/ip_allowlist`. A fresh read matters because a replace swaps in the whole list and removes any range the request leaves out.